`claude-lock.json` gets entries even from an `ant apply` run that fails partway: whatever Claude API resources the `ant` CLI created before the failure are recorded. CI should commit this lockfile to the default branch at the end of the job, whether the apply succeeded or not. When the update is lost, the next run creates the new resources a second time, scheduled deployments included. If the earlier run also updated a resource, the next one refuses to apply instead.